# Where Claude Code keeps background session state

Agent view, a research preview feature of Claude Code opened with `claude agents`, manages background sessions: full conversations that keep running without a terminal attached. A background service called the supervisor runs them, and their state is stored under the Claude Code config directory. That directory is `~/.claude` by default. When `CLAUDE_CONFIG_DIR` is set, the supervisor uses the directory it names and runs as a separate instance with sessions of its own.

Two files belong to the supervisor itself. `~/.claude/daemon.log` is its log. `~/.claude/daemon/roster.json` lists the background sessions that are running, and the supervisor uses that list to reconnect after a restart.

Each session also has a directory at `~/.claude/jobs/<id>`, which contains two things worth knowing:

- **`state.json`** holds the per-session state that agent view displays. The way to read it is `claude agents --json`. The files under `~/.claude/jobs/<id>/` are not a stable interface, so programs should not parse this file.
- **`tmp/`** is the session's scratch directory. Claude's `Write` and `Edit` calls inside it go through with no permission prompt. Deleting the session removes the directory.

A session does not need to work out its own path. Claude Code sets the `CLAUDE_JOB_DIR` environment variable in every background session to that session's `~/.claude/jobs/<id>` directory. A shell command that the session runs can therefore write to a location that parallel sessions won't collide with:

```bash
echo "step 2 finished" > "$CLAUDE_JOB_DIR/tmp/progress.txt"
```

Three sessions running this same line write three different files.